**Q: A colleague told me MCP already has preflight checks for tools and trust labels. Are those in the spec now?**

As of the MCP Tool Annotations Interest Group charter dated 2026-04-20, both were still proposals. Preflight checks correspond to SEP-1862, titled "Tool Resolution (preflight checks)", written by @SamMorrowDrums. Trust labels correspond to SEP-1913, titled "Trust and Sensitivity Annotations", written by @SamMorrowDrums and @rreichel3. An SEP is a proposal to change the Model Context Protocol specification, and each of these two had Draft status at that date. Both sit on the Interest Group's initial discussion agenda, where they get review and feedback. The group's output is non-binding, and adoption would happen through the SEP process.